Mei, a data engineer, typed a careful three-paragraph answer to a question from one of her unattended Claude Code jobs, and the send failed. Having lost such an answer once before, she had a habit of drafting every reply in a text editor first.

She was replying from agent view, the research-preview screen opened with `claude agents` for managing background sessions, which are conversations that keep running without a terminal attached. Claude Code v2.1.208 addressed her worry. A reply that couldn't be delivered, either because the background service was unreachable or because the send failed, began to be saved and then sent as the session's next prompt when its process started again. Before that release, a reply lost while the background service was unreachable was discarded. On v2.1.208, Mei's answer reached the session once its process was running again, without retyping.